**Update devices before listing blocked labels**

A device running an old Claude Desktop release may let Claude read labeled content even though an administrator has listed the label. Releases earlier than 2.37337.1 disregard the list entirely. File checks begin with 2.37337.1, while email checks begin only with 5.1231.0, so versions between the two check files but not mail. Because the `staggered` release channel delivers updates later, devices on it may lag. Updating the app is the first step in setting up Microsoft Purview sensitivity label blocking on the local Microsoft 365 connector.